**Q: We have an FLP Sandbox setup in our UI5 project. The UI5 Modernization plugin has its own command for that, doesn't it?**

It does. In the UI5 Modernization plugin, a toolkit for modernizing SAPUI5 and OpenUI5 applications, the command for FLP (Fiori launchpad) Sandbox configurations is:

```
/modernize-flp-sandbox
```

It modernizes FLP Sandbox configurations separately. That makes it distinct from `/modernize-ui5-app`, which launches the full five-phase workflow, and from individual skills like `/fix-js-globals` or `/fix-deprecated-controls`, which are used for targeted fixes. The plugin requires a UI5 project with `ui5.yaml` and a clean git working directory.